# Design note: a gateway that receives Claude API spans

**Context.** We run an OTLP/HTTP gateway on HTTPS port 443 and register it as a telemetry destination, the record that tells the Claude API where to send OpenTelemetry spans. Our organization is on Claude Platform on AWS.

**Authentication.** The gateway checks a secret in a request header that we configure on the destination. We rejected an IP allowlist, because on Claude Platform on AWS the addresses that deliveries come from can change.

**Identifying the traffic.** Every delivery carries `User-Agent: Claude-Platform`. The gateway records that header in its access log so that we can filter for these requests.

**Compression.** The API gzips its requests and marks them with `Content-Encoding: gzip`, so the gateway will decompress request bodies. A fallback exists: when an endpoint answers a compressed request with `400`, `406`, `415` or `422`, the API immediately sends the same spans again uncompressed. After that, it usually leaves later requests to that destination uncompressed for about a day. If our logs show uncompressed deliveries, we will look for an earlier response with one of those four codes.

**Time budget.** Three deadlines apply:

- The TLS handshake must complete within 5 seconds on each request.
- Response headers must be sent within 5 seconds on each request.
- A delivery gets 10 seconds in total, and any resend counts toward it.

The total matters for the compression fallback. A slow rejection of the gzip request leaves less of the 10 seconds for the uncompressed resend, so the gateway should respond promptly whether it accepts or rejects.